**Q: My Claude Code login keeps failing and I honestly can't tell why. Is there a general reset I should try before digging any deeper?**

There is. When the cause of a Claude Code login failure isn't clear, a clean re-authentication resolves most cases. It takes three steps:

1. Run `/logout` inside Claude Code to sign out completely.
2. Close Claude Code.
3. Start it again with `claude` and go through the authentication process from the beginning.

During the third step, the browser may not open by itself. In that case press `c` to copy the OAuth URL, the sign-in link, to your clipboard and paste it into a browser manually.